# Installation settings for organization-owned Plugins

In the Claude API's Plugins API, which is available to Claude Enterprise organizations only (not to Claude Platform, also called Claude Console, organizations, and not to organizations with HIPAA readiness enabled), an installation setting records which members a Plugin is for. An administrator reads these settings with the List Plugin Installation Settings endpoint:

```
GET /v1/organizations/plugins/{plugin_id}/installation_settings
```

Results come back with the most recently created setting first.

## Targets

Every setting belongs to a target, and there are two kinds. A target of `{"type": "organization"}` covers every member of the organization and marks the Plugin's own organization-wide setting. A target with `type: "rbac_group"` also carries an `rbac_group_id`, and it marks the setting that one RBAC Group holds for itself.

The list contains each RBAC Group's own setting, plus the organization-wide setting when the Plugin has one. While a Plugin inherits the default of its marketplace, it has no organization-wide setting of its own, and no such entry appears in the list.

## Preferences

The value that a target holds for the Plugin is its `installation_preference`. The API names four values: `required`, `auto_install`, `available` and `not_available`. If a stored value is one that the API does not yet name, the endpoint returns it as stored, so a client can receive a string outside those four.

## Ownership decides whether the list exists

Installation settings belong to Plugins that the organization owns. A Plugin owned by a member has shares instead. Asking this endpoint about a member-owned Plugin therefore produces a 404, not an empty list.